**The comma in a Claude Code hook matcher**

A comma inside a Claude Code hook matcher separates alternatives, doing the same job as the pipe character. The matcher is the string that decides which occurrences of an event trigger a hook. These two values are equivalent, and on a tool event such as `PostToolUse` each one fires for the `Edit` tool or the `Write` tool:

```json
"matcher": "Edit, Write"
```

```json
"matcher": "Edit|Write"
```